While testing a shared-browsing feature for a software company's help desk, a QA analyst notices two different codes: one saved by the backend before the customer started sharing, and another that appeared in the browser afterward. She files a ticket asking which one support agents should be given.

In Zoom Cobrowse that code is the PIN, and the answer is the one from the browser. The Zoom plugin's "Two Roles Pattern" guide, in Anthropic's knowledge-work-plugins repository, says that in practice the PIN to hand to agents is the value emitted by this customer SDK event:

```
session.on("pincode_updated", ...)
```

The guide treats this event as the source of truth for the PIN. It warns not to rely on placeholder or provisional PIN values from pre-start backend records for user-facing flows, which covers the first code she saw.